# Troubleshooting `GET /v1/skills` on the Claude API

List Skills, reached at `GET /v1/skills`, is the Claude API endpoint that returns skills one page at a time. Three problems are covered here.

**Symptom: some skills are missing from the result.**
Look at `next_page` in the response. The body has two fields, the `data` array of Skill objects and `next_page`. A string in `next_page` means you have seen only part of the list. Repeat the request with that string as the `page` query parameter.

**Symptom: the paging loop never ends, or returns the same skills.**
Check two things in the client. First, each request's `page` value should be the `next_page` token from the response just before it. It is a string token, not a page number that you increment. Second, the loop should exit when `next_page` is `null`, the signal that no results remain.

**Symptom: the call fails with HTTP 400.**
Read `error.details.error_code` in the response body. List Skills has two specific codes:

| `error.details.error_code` | HTTP status |
|---|---|
| `claude_code_key_creator_not_member` | 400 |
| `organization_on_hold` | 400 |

Both share status 400, so the status line cannot tell them apart, and logging the error code is what separates the two cases. These are not the only possible failures. Like any method in the Claude API, List Skills can also return the general HTTP errors, so error handling needs a branch for responses that match neither code.